**Proving that `cache_control` has an effect**

Adding `cache_control` to a Claude API request does not show that the cache gets used. To find out, send the same prefix several times and see how many tokens come from the cache. A count that remains zero points to a silent invalidator, a varying detail in the prefix that defeats reuse. The count is `response.usage.cache_read_input_tokens`, printed here with the TypeScript SDK's `client`:

```typescript
for (let i = 0; i < 3; i++) {
  const response = await client.messages.create({
    model: "claude-opus-5-6",
    max_tokens: 16000,
    cache_control: { type: "ephemeral" },
    system: "You are an expert on this large document...",
    messages: [{ role: "user", content: "Summarize the key points" }],
  });
  console.log(response.usage.cache_read_input_tokens);
}
```